Threat Intelligence is a capability of Doppel, the social engineering defense platform powered by Claude. As Doppel's Claude Marketplace listing describes it, Threat Intelligence takes isolated signals and links them into a single campaign. The stated result is a full picture of the attacks targeting a business, and the business can use that intelligence to strengthen its defenses.